**I assumed `packages/api/.claude/settings.json` inherits from the root `.claude/settings.json`, so I only listed the differences. Is that how Claude Code does it?**

No. In a Claude Code monorepo setup, the `.claude/settings.json` in each subdirectory has to be self-contained; you can't treat it as a layer on top of a root settings file. Put everything that area needs into its own file. For `packages/api/`, that could mean the `worktree` settings, the `additionalDirectories` list for sibling access, and the `Read` deny rules, all together.

The same applies to any subdirectory of a large single-tree codebase. CLAUDE.md files behave differently: a session started in `packages/api/` loads both the root CLAUDE.md and `packages/api/CLAUDE.md`.